**Which agent ID appears when an inline agent or outcome evaluation calls**

When a call in Claude Managed Agents comes from an inline agent or an outcome evaluation, the JWT that Anthropic signs reports the ID of the session's agent. In other cases it reports the ID of the agent making the call. Either way, the value lands in the `agent_id` claim of the workload authorization grant, which your authorization server verifies before issuing an MCP access token. You can use the claim to narrow access. This beta feature is available on request.